Two engineers on the same team, Amara and Felix, compare notes on Claude Code's `--bare` flag and disagree. On Felix's machine an interactive bare session connects his usual MCP servers and runs background work. On Amara's it does neither.

A version difference explains it. Before v2.1.286, bare mode's session limits held only partly. An interactive `--bare` session connected the MCP servers that a normal session would, every `--bare` session sent system reminders, and background tasks stayed available.

From v2.1.286, which Amara runs, only MCP servers supplied on the command line connect, for example with `--mcp-config`. Claude gets prompts and tool results without system reminders, and it can't run background commands or background subagents. Felix's install is older than v2.1.286, so his bare sessions will follow the full limits once he updates.